An internal developer portal lets staff pick a Claude model from a dropdown, and someone maintains a spreadsheet of what each model allows. Whenever the team adds a model, the sheet has to be edited by hand, and it drifts out of date.

The Models API fits this job. It lets developers query a Claude model's limits and capabilities programmatically, so the portal can ask for that information in code instead of relying on copied numbers. Claude Sonnet 5.5, whose Claude API model ID is `claude-sonnet-5-5`, is among the models that can be queried this way.

Today the spreadsheet holds entries such as the 1M-token context window and 128K maximum output of Claude Sonnet 5.5. The maintainer can have the portal query the Models API for limits and capabilities and use the results when it describes each dropdown choice.